A QA engineer tests desktop point-of-sale software with an agent that lets Claude operate the screen. One reply contains several actions. Her harness passes them to the same concurrent executor it uses for database lookups, and it carries on when an action fails.

That handling is wrong for this tool. For most tools, the Claude API leaves execution order to the developer, but the computer use tool and the browser use tool are stricter. Several of their member tool calls in one turn form a batch action. Run a batch sequentially, in the order the calls appear, and stop at the first failure.

The calls after the failure aren't executed, yet each still needs a `tool_result` in the next user message. Their content isn't free-form: the computer use tool and the browser use tool each define the exact text to return for skipped calls.